Does the company have a Claude Console organization? That question settles whether a business can pull daily Claude Code usage metrics programmatically when its claude.ai organization is on the Team plan. A Console organization can be used with the Admin API, while organizations on the claude.ai Team plan can't use that API at all. The restriction reaches the Claude Code Analytics API too, as it is part of the Admin API.